**400 or 404 when naming an organization**

When a call to list Connector Requests in the Claude API names an organization and fails, the status code points to the kind of problem. A 400 follows a malformed value, one that is not a UUID and not an ID starting with `org_`. A 404 follows a target the key cannot read: it is outside the key's parent organization, it lacks the Connectors API (in beta, Claude Enterprise only), or it differs from the single organization that the key is limited to. The parameter behind these errors is `organization_id` on `GET /v1/organizations/connector_requests`.